**Two things a customer's access token refuses**

With a customer's access token, a Claude API request under linked billing (beta) can't do either of the following, and each attempt returns `400 invalid_request_error` with no error code:

- Set `bill_to: "self"`. Requests that you pay for go out as your operator service account.
- Name a different user profile. The request may name only the profile of the customer whose token it uses.